A monitoring service listens on a port of every machine in an aquarium-supply retailer's Kubernetes cluster. The platform engineer expects the agent's network rules to keep it away from those ports.

They don't cover them. The `cma-sandboxes` Helm chart for Claude Managed Agents (beta) runs each session's sandbox pod behind network policies, but the ports that the cluster's own nodes listen on fall outside those policies. A node is one of the machines that runs the pods. The gap exists on every cluster, whether GKE, Amazon EKS, or another kind, and in either egress mode: the default, or `fqdnGke` on GKE with Dataplane V2.

Isolating the nodes is therefore the engineer's job. The chart's install guide in the `anthropics/anthropic-cli` GitHub repository covers it under "Node isolation you own."